An assistant expected to know about events from September 2026 is better matched by some Claude models than by others. Knowledge is most extensive and reliable through October 2026 on Claude Opus 5.6 and Claude Sonnet 5.6. It is so only through June 2026 on Claude Haiku 5.5, Claude Fable 5.2 and Claude Sonnet 5.5, the last of which also has June 2026 as its training data cutoff. The date that separates these two groups is each model's reliable knowledge cutoff.